A help desk technician, Andre, gets a ticket asking why a project manager can open the billing pages. The manager belongs to five groups, and Andre has been comparing their roles in a spreadsheet.

Claude Enterprise plans offer "View effective role" for this question. It shows the combined result of the custom roles: every capability, admin permission, and connector that the member has, along with the role that grants each one. Andre goes to Organization settings > Members, finds the project manager, opens the "⋮" menu on the right side of the row, and selects "View effective role." The same option is in the "⋮" menu of a group's row in Organization settings > Groups.

For a member, the option appears only when their role is "Custom" and at least one custom role is assigned through a group. The view is read-only.